The `System` field sits next to `Messages` in `anthropic.MessageNewParams` and holds the system prompt for a Claude API request made with the Anthropic Go SDK. Its value is a slice of `anthropic.TextBlockParam`, and the prompt's wording goes in the `Text` field of an element. Here `messages` is an existing `[]anthropic.MessageParam`.

```go
message, err := client.Messages.New(context.TODO(), anthropic.MessageNewParams{
	Model:     anthropic.ModelClaudeOpus5_6,
	MaxTokens: 1024,
	System:    []anthropic.TextBlockParam{{Text: "Be very serious at all times."}},
	Messages:  messages,
})
```